Claude for Word is a sidebar in Microsoft Word for drafting, revising and restructuring the document that is open. It turns an outline or rough notes into a structured first draft in the team's template, and it helps work through reviewer comments and tracked changes in place. Claude for Word can also pull context from connected sources to ground the writing, so that claims in the document trace back to where they came from.